Guzzle (`guzzlehttp/guzzle`) is the HTTP client recommended for use with the Anthropic PHP SDK, the PHP library for the Claude API. The SDK relies on PSR-18, a PHP standard for HTTP clients, and it automatically discovers whichever PSR-18 client is installed. Guzzle is therefore not the only client that works. It earns the recommendation because the SDK configures it for streaming responses with no additional setup from the developer.